**Forty more turns will carry the same summary at the top of `messages`. Does each of them rerun the summarizer and charge me for it?**

No. With on-demand compaction on the Messages API (beta, `compact-2026-09-04`), the summarizing happens in the one request that sets `"compaction": {"type": "summarize"}`, and that call is billed like any other request. It returns a signed `compaction` block holding the summary text and a signature.

Putting that block back into `messages` on later requests adds no compaction cost, whether it rides along for two turns or forty. Place it first, in place of the messages it summarizes, and send it exactly as returned. Each of those later requests still needs the beta header.